**Q: I've built Electron apps for years, but never with an AI agent inside. Does Anthropic have a desktop example that uses the Claude Agent SDK?**

Look at Anthropic's Excel Demo, an Electron application that shows how to integrate the Claude Agent SDK with a desktop app. It also illustrates two other techniques: having Claude assist with data organization and spreadsheet design, and working with Python scripts to generate complex spreadsheet structures. That makes it a useful reference if your project combines a desktop interface, an agent and scripted file generation.

One limit applies. The Excel Demo is meant for local development only, so it should not be deployed to production or used at scale.